Where should a developer look first for real numbers on a slow Claude API application, with no budget for test requests? The cheapest evidence is whatever the application has already recorded about its calls. Two items matter for each call: when it happened, given by the timestamp, and the `usage` object. Rolled up task by task, these timing logs give a latency picture without any API charge.